A car dealership group wants to add one lease-comparison script to the `financial_skill` bundle that its sales assistant already uses. The developer's plan is to send just the new script and let the platform merge it with the rest.

Custom Agent Skills on the Claude API are updated by creating a version, and a version is a complete snapshot with no merging. Any file left out of the upload is missing from the new version. The right move is to drop the script into the local directory and upload everything, here with the Python SDK:

```python
from anthropic.lib import files_from_dir

client = anthropic.Anthropic()

new_version = client.skills.versions.create(
    skill_id="skill_01AbCdEfGhIjKlMnOpQrStUv",
    files=files_from_dir("financial_skill"),
)
```

That call sends `SKILL.md`, the older files and the new script together. The `name` in `SKILL.md` has to match the one the Skill already has.